After pausing his automation in Claude Code, technical writer Yusuf noticed that two add-ons he had installed went quiet. His company's add-on carried on as usual, and so did the ones that shipped with Claude Code.

The add-ons are mods, plugins whose code registers hooks, and `disableAllHooks` stops them too:

```json
{
  "disableAllHooks": true
}
```

Which mods stop depends on where the key is set. Yusuf set it in `~/.claude/settings.json`. In that file, or any other settings file outside managed settings, the mods he installed stop and the organization's mods keep running. Set in managed settings, the key stops the mods in every installed plugin, including the organization's.

Mods built into Claude Code keep running in both cases. Each built-in mod has its own switch, so Yusuf would use that switch to turn one off.